**Q: Before building out a whole model, which checks does the excel-demo xlsx skill consider essential for getting formulas right?**

Three checks appear under "Essential Verification" in the xlsx skill from the excel-demo of anthropics/claude-agent-sdk-demos. First, test 2-3 sample references and confirm that they pull the correct values before building the full model. Second, confirm the column mapping, meaning that column numbers match the intended Excel letters; the skill's example is that column 64 is BL, not BK. Third, account for the row offset: Excel rows are 1-indexed, so DataFrame row 5 corresponds to Excel row 6.